Files, message batch results, and the workspaces that store them are still there after you remove an end customer's record from Claude Platform. So are the trust and safety records that Anthropic holds about the customer's `uprof_` ID. None of these falls within the scope of deleting a user profile with `DELETE /v1/user_profiles/{id}`, which covers the profile itself and details you gave it, such as `name`, `external_user_details`, and `metadata`.